**Part 0 of the litigation-legal cold-start interview: who is using the plugin**

Part 0 of the cold-start interview in the litigation-legal plugin (anthropics/claude-for-legal) asks who will use the plugin day to day and offers three options. The first is a lawyer or legal professional: an attorney, paralegal, or legal ops working under attorney oversight. The second is a non-lawyer with attorney access, such as a founder, business lead, contracts manager, HR or procurement, who can consult an in-house or outside attorney. The third is a non-lawyer without regular attorney access, who is handling things alone.